**Dropping an old header, checking the SDK version**

Following an old tutorial, a hobbyist writing a tabletop campaign assistant copies a special header into every request that uploads his maps and notes. He wonders whether it is still required.

It isn't. The Claude Platform Files API, which stores files for reference by `file_id` in Messages API requests, is out of beta, and the `files-api-2025-04-14` beta header is no longer needed. Python code calls `client.files` directly:

```python
import anthropic
from pathlib import Path

client = anthropic.Anthropic()
notes = client.files.upload(file=Path("campaign_notes.pdf"))
print(notes.id)
```

One condition applies: this form works only with version 0.124.0 or later of the Anthropic Python SDK, so an older installation must be upgraded first. Removing the header also changes one response detail. Without it, `expires_at` is returned as `None` for files with no expiry, while requests that send the header get `expires_at` only when an expiry is set.